A developer at a telehealth company argues to his security lead, Ingrid, that a green check mark beside a Claude Code feature means she has to let the team use it. Their Claude Enterprise organization has the HIPAA configuration applied, the setting that puts local Claude Code and Cowork sessions under the Business Associate Agreement (BAA) with Anthropic.

He is reading too much into the label. When a Claude Code or Cowork feature is marked "Covered", it means only that the organization's BAA applies, so the feature can be used to process protected health information. Whether to permit the feature is a separate matter that the organization decides for itself. Bypass permissions mode, one of the modes that let Claude act with fewer approvals from the member, is such a case. Ingrid and her organization can still choose not to allow it.